**I've held off on adding a status line to Claude Code because I figured every refresh is another call to the model. How many tokens does it burn?**

None. The Claude Code status line, the customizable bar at the bottom of the interface, does not consume API tokens. It runs locally: Claude Code executes the shell script you configured, passes it JSON session data on stdin, and shows what the script prints. That holds even when the bar displays figures such as context window usage or session cost, since the script reads those values from the JSON that Claude Code hands it.